**Q: Is the token task budget for Claude a plain number somewhere, like `MaxTokens`? I'm on the official C# library and everything I've written uses `client.Messages.Create`.**

A task budget is an object nested inside another object. In the Claude API C# SDK you build a `BetaOutputConfig` and set its `TaskBudget` property to a `BetaTokenTaskBudget`:

```csharp
new BetaOutputConfig
{
    TaskBudget = new BetaTokenTaskBudget { ... }
}
```

Your call site has to change as well. Task budgets are a beta feature, so the request goes through `client.Beta.Messages.*` instead of `client.Messages.*`. That path takes its types from `Anthropic.Models.Beta.Messages`. Both that namespace and `Anthropic.Models.Messages` define a `MessageCreateParams`, so pick the beta one for any request that carries a budget.